`programs.efs` (`Programs.Efs` in C# and Go) on a customer's user profile can be empty: `null`, which is `None` in Python and Rust, `nil` in Ruby and `Optional.empty()` in Java. Its meaning depends on what the platform did. If the platform removed the customer's eligibility mark for Enterprise Frontier Safeguards (EFS), the empty value is expected. If the platform left the mark alone, the platform follows the steps for the case called "A customer has no status".